**Resumable Messages on the two Google Cloud offerings**

Claude is offered on Google Cloud in two forms, Claude Models on Google Cloud (Anthropic managed) and Claude Models on Google Cloud (Google managed). Resumable Messages is in beta on both, under the beta header `resumption-2026-10-08`. With the feature enabled, a response that pauses can return a resumption token, which a later request sends to continue the turn. Each offering adds its own rules.

Timing is the concern on the Anthropic-managed offering. The server timeout, which is how long the API works on one request, is 60 minutes by default. A request on this platform can end after 30 minutes, well before that default, and a request that ends this way carries no resumption token. The remedy is to give the top-level `server_timeout_minutes` field a value from 15 to 29, which lets the turn pause first.

The Google-managed offering changes who owns a token and where one can be used. The general rule is that only the organization and workspace that received a token can use it. Here the Google Cloud project stands in for both, so a token works only for the project that received it. Google Cloud batch prediction jobs are excluded from resumption in both directions: a request inside such a job gets no token, and it can't send one.

One more limit on the Google-managed offering is independent of resumption. Message threads aren't available there, whether Resumable Messages is on or off.